An analyst who wants an investment model to rest on current figures, without collecting them manually from one platform after another, can let Claude reach the data providers itself. The starting point is Claude's settings, where a browsable library lists tools from trusted financial partners. These links between Claude and outside data platforms are called connectors, and the list is the connector library.